The `study-plan` skill in the Law Student plugin of Anthropic's claude-for-legal repository accepts four flags:

```
[--build | --update | --status | --cram]
```

Two of them serve as defaults. `--build` applies when no plan exists yet: it gathers the student's inputs, builds the phase structure and a daily schedule for the first two weeks, and writes `study-plan.yaml`. `--update` applies when a plan already exists: it re-reads `session_history`, adjusts subject priorities and `weekly_hours`, and fills in the next stretch of the daily schedule.